**Q: I verified prompt caching when we set up our Claude integration. Now I'm comparing models and effort levels, and one option looks oddly expensive. The cache is already ruled out, right?**

No. A check at setup only describes the configuration you had then. Prompt-cache health has to be verified again after every model or effort change, including each step of the model × effort walk (the step-by-step comparison of model and effort combinations in a cost-reduction search).

Changing either lever can break a healthy cache without any warning, and the resulting cost increase looks like something the model is doing. Before concluding that this option is expensive, confirm that breakpoints are set, that the cached prefix has no dynamic content, and that `cache_read_input_tokens` is still nonzero in that option's responses.